**Two opposite defaults: reading and writing in Anthropic Sandbox Runtime**

Anthropic Sandbox Runtime (srt) is a tool that enforces filesystem and network restrictions on processes at the OS level. It is a beta research preview, and its configuration formats may evolve. Its filesystem settings follow two different patterns. Reading is deny-then-allow: every read is permitted until a rule says otherwise. Writing is allow-only: every write is refused until a rule permits it.

Two arrays govern reads. `filesystem.denyRead` names paths that may not be read, and leaving it empty grants full read access. `filesystem.allowRead` re-opens paths inside a denied region, and it takes precedence over `denyRead`. On macOS, `"denyRead": ["/Users"], "allowRead": ["."]` closes all of `/Users` and then re-allows the current directory.

Writes have their own pair. `filesystem.allowWrite` names the writable paths, and an empty array means no write access. `filesystem.denyWrite` carves exceptions out of those paths and takes precedence over `allowWrite`. The order of priority is therefore reversed: for reads the allow wins, and for writes the deny wins. With `"denyWrite": [".env"]`, the `.env` file cannot be written even when the current directory is allowed.

A short list of paths is writable without appearing in any array. These are the child process's stdio and `/tmp/claude`, plus `~/.npm/_logs` and `~/.claude/debug`, which are included as a convenience. The two home directories depend on the read rules. When a `denyRead` entry covers them they are dropped, unless an `allowRead` entry beneath that deny re-opens them. Anyone who denies reads on the home directory and still wants those two writable should list them in `allowWrite`.